**Do I have to look up my current Compose project name by hand? I'm doing the no-gap change on a Claude Enterprise MCP tunnel and the commands keep using `$OLD` and `$NEW`.**

No lookup is needed. One line, run in the install's deployment directory, sets both variables:

```bash
OLD=$(docker compose config | sed -n 's/^name: //p'); NEW=mcp-tunnel-$(date +%s)
```

`OLD` takes the running project's name from the output of `docker compose config`. `NEW` is the name for the second project, the one you start before stopping the first. Later commands pass these names to `docker compose -p`, so stay in the same shell for every step. The final step's command ends with `unset OLD NEW`, which clears both. If your install uses another install name, put it in place of `mcp-tunnel`.